Priya coordinates marketing at a furniture company whose team built four brand kits in standalone Claude Design (claude.ai/design). She isn't an owner of the organization, and she assumed that each colleague would have to move their own kit or rebuild it by hand.

Those kits are design systems, the reusable record of a brand's colors, type and components, and Claude can bring them over by migration. One migration covers the whole organization, so a single person runs it for everyone, and that person doesn't need to be an owner. Priya can start it herself from the Artifacts page in Claude. The originals in standalone Claude Design don't change. The standalone version is closing, though, and the Help Center article on migrating gives the date.

Design systems in Claude are in beta on Pro, Max, Ultra, Team and Enterprise plans, and aren't available on Free.